**A response that says to contact your account team**

You submit a bucket registration to the Claude Admin API, and the failure response tells you to get in touch with your Anthropic account team. That message has a specific cause in Enterprise Frontier Safeguards (EFS), a beta: the organization can make External Storage requests, yet Anthropic hasn't approved it to use customer-owned storage. External Storage is the API's term for Anthropic's record of your bucket. What is missing here is the organization's approval, not its ability to send the request.